Say a Claude Enterprise organization wants a further install of an MCP tunnel that already exists. The Owner creates no new tunnel. They open the existing tunnel's page in claude.ai and issue a fresh credential named for the new install, choosing its lifetime under **Expires in**. The value displays only once, so it is copied then, and its expiry date is written down for tracking. That credential is a connect token, made with **Create connect token** under **Connect tokens**, and a tunnel client using it can receive any of the tunnel's requests.